`code-review`, `incident-response` and `system-design` are three skills in Anthropic's knowledge-work engineering plugin, where a skill is domain knowledge Claude uses automatically when relevant. `code-review` examines code for bugs, security issues, performance and maintainability. `incident-response` triages and manages production incidents with status updates, runbooks and postmortems. `system-design` designs systems and services, covering architecture diagrams, API design and data modeling.